**What does the FiftyOne plugin in the Claude marketplace actually do? Is it a Voxel51 thing?**

The FiftyOne plugin, listed in the Claude plugin marketplace, is for building high-quality datasets and computer vision models with FiftyOne. FiftyOne itself is the open-source platform made by Voxel51, so the Voxel51 connection is real. In practice the plugin lets you work with FiftyOne through natural language. You can use it to manage and visualize datasets, analyze models, find duplicates and run inference. Its listing describes it as a set of specialized skills that connect to the FiftyOne MCP Server, which must be running for dataset operations.